**Flipped tasks and the two levers they feed**

Flipped tasks are those whose outcome changed between settings in a Claude API effort sweep, producing what is called a mixed curve. They are the candidates for two selective levers. The first runs everything at a low setting and re-runs only failures at a higher one, which needs a usable failure signal such as tests, a checker or a validator. The second varies effort between user turns through the per-message form, where accepted, raising it only for turns that need it.